Questions about how things work at the user's own company, whether benefits, holidays, expenses, travel, onboarding, IT how-to, or the rules for leave and PTO (paid time off), can be answered in Claude from that company's policies and published documents. Policies, procedures and workplace guidance in UKG are the subject matter. The UKG Anywhere plugin for Claude assigns this work to its Search Documents skill, identified as `search-documents-skill`.